**I run the firewall in front of our LLM gateway. Which rule is blocking Claude Code sessions with `403`, and what should I change?**

Exempt the gateway's `/v1/messages` path from request-body inspection. The rule involved depends on your stack. On AWS WAF, it's the managed rule `CrossSiteScripting_Body`. On nginx with ModSecurity, look at the equivalent OWASP CRS body rules.

These rules fire because Claude Code's prompts contain source code and XML-style tags that match cross-site-scripting patterns. You can recognize the problem by a `403` with an HTML body, such as `403 Forbidden`, paired with gateway logs that record no incoming request. Don't rely on a short curl request to detect it, since that passes even while real sessions are blocked.